Collectors photograph vinyl record sleeves and paste in their inventory lists, and an appraisal app returns notes on each pressing. The roadmap adds two wishes: generated cover art for missing sleeves, and commentary on this week's new releases. The developer checks both against Claude Opus 5.5.

The core feature fits. Claude Opus 5.5 accepts text and images inside a 1M-token context window, so sleeve photos and long lists can travel together. Its output is text, which covers the appraisal notes but not the artwork.

For recent releases, the dates matter. Claude Opus 5.5 has a training data cutoff of June 2026, and its reliable knowledge cutoff, the date through which its knowledge is most extensive and reliable, is June 2026 too. Details of later records should be supplied in the prompt.